A company that sells a coding agent for web shops sees its per-session bill climb. The traces show the main agent repeatedly handing pieces of work to helper agents, and the system prompt does encourage it to split up jobs whenever that seems useful.

Those helpers are subagents. How often Claude Fable 5.2 turns to them varies with the tasks and with the harness, meaning the surrounding code and prompts that run the model. In an agentic coding product where the prompts invite delegation, Claude Fable 5.2 delegates readily. Subagents can make up a large share of a session's cost, so they are a sensible place to look when spending rises. The team should reread the lines that invite delegation and set expectations for subagent use, a topic that Prompting Claude Fable 5.2 covers.